**Change record: three edits to a Claude ticket-routing prompt**

This hypothetical record describes revisions to the classification prompt of a support router that calls `claude-haiku-5-5` on the Claude API. The router returns one intent, a label for the customer's request, per ticket.

**Edit 1: a rule about sentiment.** The old prompt said nothing about tone. Faced with a dissatisfied customer, Claude might put the emotion ahead of the underlying problem, so a prompt should direct when sentiment is prioritized and when it is not. The team wants routing by intent alone and adopted this sample wording:

```text
Ignore all customer emotions. Focus only on analyzing the intent of the customer's request and what information the customer might be asking for.
```

A team that wants sentiment to count in some situations would describe those situations instead.

**Edit 2: an order of priority.** Tickets that bundle several issues into one interaction can make the primary concern hard for Claude to identify. Clarifying the prioritization lets it better rank the intents that it extracts. The order below is this team's own choice:

```text
If a ticket contains several intents, rank them in this order and return
the highest: Payment Processing, Refund Requests, Order Status,
Product Information.
```

**Edit 3: a stated distinction.** The prompt already held sample tickets for two close intents. Particularly nuanced intents call for more than samples: the prompt should also state what makes each one different, so that Claude can apply the distinction to other tickets. The team added its own definitions:

```text
Invoice Clarification: the customer asks what a charge on a bill means.
Refund Requests: the customer asks for money to be returned.
```